Keep **Check prompts and tool calls** on alongside Inference hooks file checks (beta, Claude Enterprise). Pasted text, voice text, and plain text or code files that the app sends as text with a claude.ai message get no file check, so a prompt check is the only way the organization's AI security server can see them. Two limits remain. The text can be stored before the server answers, and for a long text the prompt check might see only part of it, or nothing.